To step through pending playbook update proposals in the `commercial-legal` plugin from Anthropic's anthropics/claude-for-legal repository, a user supplies no arguments, because the proposals are read from the pending proposals file. The skill's examples also include an automatic run that follows a notification from the playbook-monitor agent. Its argument hint reads "[no arguments needed — works from the pending proposals file]". The skill is `review-proposals`, and the user calls it like this:

```
/commercial-legal:review-proposals
```